A backend engineer is porting an agent from TypeScript to Python so that it fits the rest of her team's stack. The TypeScript version runs custom code at many points in a session, and she needs to know which of those points still exist after the move.

These points are hook events, moments at which the Agent SDK calls a function she supplies. The Python Agent SDK's `HookEvent` type lists ten of them:

```python
HookEvent = Literal[
    "PreToolUse",
    "PostToolUse",
    "PostToolUseFailure",
    "UserPromptSubmit",
    "Stop",
    "SubagentStop",
    "PreCompact",
    "Notification",
    "SubagentStart",
    "PermissionRequest",
]
```

The TypeScript Agent SDK supports additional events that the Python SDK does not. Before porting, she compares each event her TypeScript code uses against these ten names, since anything outside the list is not a supported Python hook event.